Someone working in a coding agent who wants to look through AppTweak's API documentation, or run requests against that API from the same place, can find a plugin for the job in the Claude marketplace. The listing describes it this way: "Explore the AppTweak API documentation and execute API requests from your coding agent." AppTweak itself makes the plugin, and its name is AppTweak API.